# Worked example: switching a console-managed fleet to Claude Platform on AWS

An administrator manages Claude Desktop on 3P through the Enterprise Admin Console and wants it to use Claude Platform on AWS, the Claude API that Anthropic operates and AWS bills. Because the console is in use, she enters the connection there and does not export a file from the app.

**Checking other products first.** Before saving the provider, she looks at what else the console manages. Claude Code outside Claude Desktop ignores this connection. It takes its provider and credentials from the computer and doesn't start when the computer sets no provider. The Claude for Microsoft 365 add-in can't connect through this connection at all.

**Preparing devices.** She updates every device to Claude Desktop 19.9903.0 or later and allows network access from them. Then she prepares AWS sign-in and tests the connection in the app on a laptop that the console doesn't manage.

**Entering the connection.** On claude.ai she switches to the deployment's organization and opens **Organization settings > Desktop 3P > Connection**. She sets **Inference provider** to **Claude Platform on AWS**, enters `us-west-2` as **Workspace region** and her `wrkspc_` ID as **Workspace ID**, picks **Interactive sign-in** as **Credential kind**, and fills in the sign-in fields.

**Restoring models.** The provider change emptied the **Models** settings. Her connection doesn't use a helper script, so it needs at least one full model ID, and she adds `claude-sonnet-5-5`. The clearing happens with any method, so she also re-enters the other model settings she wants to keep and updates a permission policy that selects models.

She clicks **Save changes** and moves on to onboarding users.